What is the smallest object that gets a GitHub project into an agent's workspace? A developer building a homework-grading tool for a coding bootcamp asks this, since the tool will mount a different student repo per run and logs every API response it receives.

A `github_repository` resource in Claude Managed Agents needs three fields. `type` is the literal `"github_repository"`, `url` is the GitHub repository URL, and `authorization_token` is a GitHub Personal Access Token with access to the repo. In Python:

```python
resources=[{
    "type": "github_repository",
    "url": "https://github.com/owner/repo",
    "authorization_token": os.environ["GITHUB_TOKEN"],
}]
```

This list goes into `client.beta.sessions.create`. The token is never echoed in API responses, so the logged responses won't contain it. The other two fields, `mount_path` and `checkout`, are optional and default to `/workspace/<repo-name>` and the default branch.